# Schema review: an invoice extractor using `response_format` with Claude Opus 5.6

A teammate submitted this JSON Schema for a Chat Completions request sent to `claude-opus-5-6` through the OpenAI SDK compatibility layer for the Claude API:

```json
{
  "type": "object",
  "properties": {
    "number": {"type": "string", "x-order": 1},
    "note": {"type": "string", "nullable": true},
    "vendor": {"type": "object", "nullable": true}
  }
}
```

**`x-order` must go.** It isn't a JSON Schema keyword. Except on Claude 5.5 and earlier models, a `response_format` schema holding such a keyword gets a 400 error.

**`note` is fine.** `nullable` is the one non-standard keyword the layer permits, on strings, numbers, booleans, arrays, and enums.

**`vendor` is not.** `nullable` on an object returns a 400 error, as it does beside `anyOf`, `allOf`, or `$ref`, and anywhere inside `allOf`.

**The proposed fallback fails.** Dropping to `json_object` or `text` also yields a 400 error. The only accepted form of `response_format` is `json_schema` with `strict: true`.

**Moving the schema into a tool gives no guarantee.** For function calling, the layer ignores `strict`, so tool use JSON may stray from the schema. Enforcement there calls for structured outputs on the native Claude API.

**Handle `finish_reason: "length"`.** The JSON may then be truncated or missing, and on models later than Claude 5.5 it may not match the schema. Throw it away and retry with a larger `max_tokens` or `max_completion_tokens`. If the retry ends identically, stop, and verify that the prompt and schema request the same keys and values.